Header, query string or body: the place where an undocumented parameter belongs determines which Anthropic Java SDK method sends it to the Claude API. A header calls for `putAdditionalHeader`. A query parameter goes through `putAdditionalQueryParam`. A property of the request body is added with `putAdditionalBodyProperty`. These methods are for parameters that the SDK's typed interface does not document or support yet.